**Why a forked Claude Code skill may not know your CLAUDE.md**

Information kept in CLAUDE.md doesn't reach every subagent that runs a skill. Two of Claude Code's built-in agents leave out CLAUDE.md and git status at startup so that their context stays small: Explore and Plan. Whatever the task requires has to be written into `SKILL.md` itself, because that content and the agent's system prompt are what the subagent starts with when the frontmatter combines `context: fork` with `agent: Explore`.